**ShipHero MCP: what the plugin is and what it contains**

ShipHero MCP is a plugin listed in the Claude marketplace on claude.com. Its listing states its purpose in one line: "Manage your ShipHero operations from Claude." The plugin links Claude to a user's ShipHero account so that the user can do two kinds of work from Claude, checking warehouse activity and taking action on it.

The connection runs through the ShipHero Public API. An API, or application programming interface, is the means by which one piece of software communicates with another. A condition follows from this design: ShipHero MCP requires a ShipHero account, and that account must have API access enabled. An account without API access enabled does not meet the requirement.

Six tools come with the plugin, and every name begins with the prefix `shiphero_`:

- `shiphero_mcp_instructions`
- `shiphero_mutation_execute`
- `shiphero_query_execute`
- `shiphero_schema_describe`
- `shiphero_schema_search`
- `shiphero_schema_validate`

The names fall into three groups. Three of them contain the word `schema` and end in `describe`, `search` and `validate`. Two end in `execute`, one with `mutation` in its name and the other with `query`. The remaining tool, `shiphero_mcp_instructions`, belongs to neither group. The marketplace listing for ShipHero MCP gives these tools by name only, without a description of each one.